The SketchUp connector for Claude, listed as Trimble SketchUp in the Claude marketplace, gives users two places to view a model it produces. A model can be previewed in Claude, or it can be opened in SketchUp, where the user can evaluate it, iterate on it or modify it manually. Users can also keep iterating with both Claude and SketchUp to refine versions of the model as desired.